Users of Samir's desktop wrapper around Claude Code complain that it sometimes goes quiet mid-task. He added a timer that shows "possibly stuck" after a pause, but he would rather tell them when a failed request is being tried again.

Claude Code reports this in the `stream-json` output of `claude -p`. When an API request fails with a retryable error, it emits a `system/api_retry` event before retrying, and Samir's interface can use it to show retry progress:

```bash
jq 'select(.type == "system" and .subtype == "api_retry")'
```

One exception applies on v2.1.246 or later. When a `401` or `403` rejects an `apiKeyHelper` credential, Claude Code makes the first two retries quietly with no event, then emits the event from the third consecutive retry onward. The quiet retries still count toward the event's `attempt` number.